A fundamental-research project can have substantial impact by scoring high on just one measure, either the amount learned or the generality of what was studied. To assess this, a scientist can ask whether textbooks will need rewriting, what new questions the result opens, whether it updates understanding of a fundamental process, and how many systems or organisms it applies to. That either-axis philosophy and those questions define the Basic Science framework in the bio-research plugin's Optimization Function Selection skill (anthropics/knowledge-work-plugins).